**A test suite prints thousands of lines: trim them first**

The Claude API does not shorten tool results, and it rejects an oversized request. An application running commands for the bash tool (`bash_20250124`) should therefore cut long output itself before filling the `tool_result`. One Python approach splits the text on newlines into `lines`, and when there are more than 100, keeps the first 100 and adds a notice:

```python
truncated = "\n".join(lines[:max_lines])
return f"{truncated}\n\n... Output truncated ({len(lines)} total lines) ..."
```

Those statements come from an application-side helper with the signature `truncate_output(output, max_lines=100)`.